**Briefing: what a Quality Register holds before you share it**

*Subject.* The Quality Register is a live dashboard of nonconformances (NCRs) produced by the Claude for Manufacturing plugin. It is private to the user until the user shares it in claude.ai, and no skill shares it.

*Sensitivity.* The plugin treats the register as internal, because customer names and customer-notification deadlines appear on it. To keep that in front of the user, every line that reports the register's URL has this sentence after it: "Internal: it lists customer names and notification deadlines. Check who you share it with."

*What is kept off the page.* NCRs and 8Ds are carried by reference, which means the identifier and a one-line summary. The documents themselves are never included, and neither is any content from a redacted customer pack.

*Supplier information.* A row can show a supplier-caused flag, but only as a flag. The supplier signal remains on its own Supply Chain page, as `command-center.md` sets out. The register's other flag marks a recurrence whose previous fix did not hold, and it appears on the affected row.

*Site boundaries.* Each register covers one site. A plant with two sites has two Quality Registers, and two Operations dashboards as well. The site name is part of each title and of every record key, and a record never lands in another site's dashboard. For a site named Fairview, a key in the `ncrs` collection follows the pattern `<site>_<ncr_ref>`:

```
Fairview_NCR-2026-0141
```

A combined multi-site view does not exist yet.